Every time Noor, a marketing analyst, needs Claude to visit another of her dozen ad and analytics dashboards in the Claude desktop app, she looks up the password and signs in by hand. She is already signed in to all of them in her usual browser.

Cookie import removes that chore. It lets users bring cookies and site data from another browser on their computer into Claude's built-in browser, the browser in the desktop app's side panel, so sites open already signed in. The import is the user's choice; without it, Claude doesn't see logins from Noor's own browser there. Cookie import is on by default on Team and Enterprise plans. In organizations that have enabled HIPAA, it stays off until an owner turns it on. The controlling setting is **Import cookies from other browsers** in **Organization settings > Capabilities**.